Self-hosting under Legacy ZDR is the only case in which Claude Managed Agents, a beta feature, is eligible for Zero Data Retention (ZDR). Outside that case it isn't eligible, so running your own sandboxes is not enough without Legacy ZDR. A related property concerns stored data: a transcript stays in place until you remove it, because a Managed Agents session is a stateful resource.